**The host that Claude Code Remote Control depends on**

Using Claude via `api.anthropic.com` is a condition for Remote Control in Claude Code. Remote Control lets a session that runs on your computer be reached from your other devices, and a setup that gets to Claude by another route cannot use it. Claude Code reports the unmet condition with an authentication error whose text is `Remote Control is only available when using Claude via api.anthropic.com`.